The legal-clinic cold-start-interview skill in Anthropic's claude-for-legal repository sets a rule for reporting on integrations it probes. Claude is told to report ✓ only if an MCP tool call actually succeeded. A connector that is configured but untested gets ⚪, along with a one-line how-to for confirming it. Reporting ✓ on the basis of `.mcp.json` declarations alone is forbidden, because in the skill's words that "misleads users into thinking something is wired up when it isn't."